An outsourced bookkeeper's client already uses newest-first costing for 2024. The client now wants averaged costing for 2025 without losing the 2024 setting.

Sending only the new date range would erase the old one. In TRES Finance, the mutation `updateCostBasisStrategyByDate` replaces ALL strategy periods, the date-specific overrides of the default cost basis strategy. The tres-cost-basis skill in the TRES Finance plugin for Claude Code therefore tells Claude to fetch the existing periods with `getCostBasisStrategyByDate` before updating a period-based configuration, so they are not accidentally overwritten.

If that query shows a `FIFO` default and the 2024 `LIFO` period, variables that keep it include both periods:

```json
{
  "defaultStrategy": "FIFO",
  "strategyPeriods": [
    {
      "startDate": "2024-01-01T00:00:00Z",
      "endDate": "2024-12-31T23:59:59Z",
      "strategy": "LIFO"
    },
    {
      "startDate": "2025-01-01T00:00:00Z",
      "endDate": "2025-12-31T23:59:59Z",
      "strategy": "AVG"
    }
  ]
}
```